**Q: Which Claude models are stuck at their normal output maximum even if I use the batches beta for longer outputs?**

Five models are marked as not having the extended output beta in batches, and they fall into two groups.

- **64K maximum output tokens:** Claude Opus 4.5 and Claude Haiku 4.5.
- **128K maximum output tokens:** Claude Opus 5.6, Claude Sonnet 5.6 and Claude Mythos Preview.

For these, submitting the request as a batch doesn't raise the ceiling. The maximum applies to `max_tokens`, which thinking and text share, so a long stretch of reasoning on Claude Haiku 4.5 comes out of the same 64K as the answer. If you need more than 128K, models such as Claude Opus 5.5 and Sonnet 5.5 reach 300K in batches with the beta.